**Copying a gift pyramid as an image**

Copy as image is an option available on a gift pyramid that Claude has drawn inline in the Claude app. A gift pyramid shows the donations a fundraising campaign needs, tiered from the lead gift down. Hovering over the pyramid reveals the options for copying it, and the resulting image can go into a deck for a board or a campaign committee.